**Change request: new EFS bucket and encryption key**

*System:* Enterprise Frontier Safeguards (EFS, beta) on Claude Models on Google Cloud (Google managed). EFS writes retained prompts and responses for our end customers to a Cloud Storage bucket in our project.

*Summary:* Replace the bucket for one region, then replace the encryption key.

*Entry condition:* The current bucket has no open Safety Cases. A Safety Case is raised when automated review finds possible misuse. We respond to each open one first and then wait until it closes. Sending a response is not enough to begin the later steps.

*Bucket steps, in order:*

1. Edit `main.tf` to add a second module block and a second output, each under a new name.
2. Run the Terraform commands again.
3. Set up notifications for the new bucket.
4. Sign in as an admin and save the new bucket.

*Key steps:*

1. Create another key.
2. Save it the same way the new bucket was saved.

*Out of scope:* Shutting down the old bucket or the old key. Anthropic still needs both for the data that is already stored, so each stays working until it expires. Cleanup jobs must skip them.

*Note for approvers:* Some end customers may hold their own key and bucket, which a platform sets on the customer's user profile through the data controls API (beta). The same duty applies there. After a key or bucket is replaced, removed or turned off through that API, whoever holds it must keep it working in Google Cloud, again because Anthropic needs it for stored data.